**What comes back: result content in the browser use tool**

Every call to the Claude API's browser use tool (`browser_toolset_20260801`) ends with a `tool_result` that the developer's application builds. Such a result may hold only `text`, `image` and `browser_state` blocks, and the expected block depends on the member tool that was called.

Two members must answer with a picture. `screenshot` captures the viewport. `zoom` takes a `region` of four viewport pixel values, `[x0, y0, x1, y1]`, and returns that area cropped and upscaled, so small labels and controls can be examined closely.

Other members answer with text that is their real output. `get_page_text` produces the visible text of the page in plain form, giving priority to the main article, and is the natural fit for articles and documentation. `find` accepts a plain-language `query`, for example `"search field"`, and produces up to 20 matching elements, tagged with references (such as `[ref_2]`) in the format `read_page` uses. `javascript_exec` runs its `text` input as JavaScript in the page context and reports the value of the final expression as text. That member is disabled by default and should remain so unless it is needed.

`navigate` shows the mixed case. After it loads an `http` or `https` URL, or follows `"back"`, `"forward"` or `"reload"`, the result is a short acknowledgment. A `browser_state` block joins it when the tab ended up with a different URL or title. An address without a scheme is treated as `https://`; any other scheme, `javascript:` included, gets an error result. The API does not filter URLs, so the application makes that check, using a URL parser instead of a string prefix.

A text result may also carry an `image` block, typically a screenshot taken after the action.